Teams that want to move a large codebase to another programming language with Claude Code can find prompts, templates and scripts for the job in the GitHub repository anthropics/code-migration-kit-with-claude-code, known as the Claude Code Migration Kit. It accompanies the blog post "How Anthropic runs large-scale code migrations with Claude Code". Anyone adopting it should expect no support: its status is reference code without active maintenance, and issues and PRs filed against it are not monitored.